`mcp__ide__getDiagnostics` and `mcp__claude-vscode__getDiagnostics` both let Claude read VS Code's errors and warnings, but in different places. The first is used in the Claude Code CLI. The second is used in the chat panel of the Claude Code VS Code extension and requires Claude Code v2.1.285 or later. A hook or permission rule has to name both tools to cover both interfaces. These deny rules in `~/.claude/settings.json` block the pair:

```json
{
  "permissions": {
    "deny": [
      "mcp__ide__getDiagnostics",
      "mcp__claude-vscode__getDiagnostics"
    ]
  }
}
```